**What stays with you and what the channel sees**

Two kinds of output come from a task you approve in a Slack channel using your own claude.ai tools. One is the result posted in the thread, which is open to everyone in the channel. The other is the detailed work Claude did along the way, which nobody but you can open. Claude Tag, Claude's Slack product, keeps that detailed work in a session, and the tools involved are called personal connectors.